**Q: I keep getting 403 from my protected MCP server with every token, and I've been adding scopes for an hour. The response never mentions `insufficient_scope`, though. Any ideas?**

Scopes may not be the cause. When a protected Model Context Protocol (MCP) server returns `403` for every token and the response has no `insufficient_scope` error, the server might have refused the request's `Host` or `Origin` header. Review the hosts and browser origins that your server accepts.

The status for a refused `Host` depends on the stack. The MCP Python SDK answers `421`, and ASP.NET Core, used for C# servers, answers `400`. On those two stacks, a rejected `Host` header therefore shows up under these codes instead of `403`.